**Sizing the output limit for one-line answers**

*My classifier replies are tiny, so I've always used a very low `max_tokens`. Can that stay once adaptive thinking is on?*

Revisit it. With adaptive thinking, where Claude chooses how much to reason, the thinking and the response text share one allowance on the Claude API: `max_tokens` (`maxTokens` in Java and PHP, `MaxTokens` in C# and Go). A limit sized for the reply alone may leave too little room once thinking is counted.

Check each response's stop reason. When one ends with `stop_reason: "max_tokens"`, it hit the cap, and you have two remedies. Raise the limit so both parts fit, or lower the effort level in `output_config.effort`, which controls thinking depth.